Assigning a phone number to an SMS campaign in the Zoom Number Management API is the operation `assignCampaignPhoneNumbers`:

```
POST /number_management/sms_campaigns/{smsCampaignId}/phone_numbers
```

DELETE on that path, `unassignCampaignPhoneNumber`, unassigns the number. To see campaigns, GET `/number_management/sms_campaigns` (`listAccountSMSCampaigns`) returns the list, and GET `/number_management/sms_campaigns/{smsCampaignId}` (`GetSMSCampaign`) returns one. In the Zoom plugin's endpoint inventory, these make up the SMS Campaigns tag.